**`enum`, `required` and `properties` in the `get_weather` schema**

Three keywords shape this `input_schema` for a Claude API client tool. `properties` lists each parameter with its `type` and `description`. `enum` narrows `unit` to two values. `required` names only `location`, and `unit` stays out of it.

```json
{
  "type": "object",
  "properties": {
    "location": {
      "type": "string",
      "description": "The city and state, e.g. San Francisco, CA"
    },
    "unit": {
      "type": "string",
      "enum": ["celsius", "fahrenheit"],
      "description": "The unit of temperature, either 'celsius' or 'fahrenheit'"
    }
  },
  "required": ["location"]
}
```

The schema belongs in the tool's definition within the `tools` request parameter.